Where a developer stands with Claude Sonnet 5.6 determines what to ask Claude for. Someone starting from nothing asks it to `build a small app that uses claude-sonnet-5-6`. Someone weighing an upgrade asks it to `list what breaks moving to claude-sonnet-5-6. Don’t edit code.` A developer ready to switch writes `migrate this project to claude-sonnet-5-6`, and one whose prompts need revising writes `update this project’s prompts for claude-sonnet-5-6. Only fix behavior that I confirm.` Each of the four requests goes after the same command, `/claude-api`, as in this example:

```text
/claude-api build a small app that uses claude-sonnet-5-6
```